Weekly marketing upkeep for a small business covers three jobs that Claude can prepare. Next week's posts are written in the owner's voice, given on-brand graphics, and cut to each channel's formats. Sales by channel from last week appear on a single page beside marketing results. New reviews get drafted replies. The posts and the replies wait for the owner's OK. Anthropic's Claude for Small Business splits this work across two workflows: `/marketing-monday`, scheduled weekly for the numbers and reviews, and `/social-content-engine`, which keeps the posting calendar full.